**Worried that locking down the network will cut my agent off from its memory store. Do I need to allowlist something for that?**

No allowlist entry is needed. Setting `"networking": {"type": "limited"}` with no other fields in a Claude Managed Agents (beta) cloud environment allows no hosts at all, yet the resources you attach to the session stay available. That covers memory stores, files and GitHub repositories.

What gets blocked is the sandbox's outbound traffic to hosts that aren't allowed. When such a request goes out on port 80 or 443 and is refused for that reason, the response is a 403 that names the blocked host. If the agent really needs that host, add it to `allowed_hosts`.